The owner of a takeout restaurant asks her contract developer how long an automated phone line for orders might take to build. The developer looks for a reported figure to start the conversation.

Michael Carpenter of Twilio gave Anthropic two timings from the Feature Factory, the self-learning development system he built with Claude Code. A full AI voice agent that takes pizza orders, with recording, transcription and SMS confirmation, took 10 minutes. A self-service IVR (interactive voice response, an automated phone menu) that used to take multiple iterations took 5 minutes and one pass.

These are Carpenter's own reported results with his system. He presented them as the payoff of its knowledge capture: hooks that catch learnings when errors occur, custom skills that retain domain knowledge from every session, and a process for keeping documentation updated.